`find_curriculum_lessons` is a Learning Commons Knowledge Graph tool that the `k12-lesson-differentiation` skill calls with `author="Illustrative Mathematics"`, but only when two conditions both hold. Illustrative Mathematics (IM) must be confirmed as the curriculum, and the teacher must have named the lesson (Scenario B3) rather than uploading or linking it. The lookup mode follows what the teacher provided:

```
ordinalName="Grade N, Unit N, Lesson N"
lessonName="<content words from the title>"
```

`ordinalName` serves a lesson named by position, with abbreviations expanded first. `lessonName` serves a lesson named by title and contains no grade, unit or lesson numbers.